While auditing a prompt for use with Claude Opus 5, look for lines that tell the model to go over its answer a second time. Claude Opus 5 already performs those checks, noticing its errors and repairing them unasked. A line like "re-verify before responding" therefore stacks on top of existing behavior, which raises the cost and leaves the results no better. The built-in behavior that makes such lines unnecessary is called self-correction.